**I've run Claude workloads for a while, but "Enterprise Data Controls" is a new name to me. What can I actually change with it?**

Two things, both on Anthropic-managed storage on Claude Platform. You can encrypt with a customer-managed key, meaning one held in your own key management service. You can also turn off Anthropic Human Review, so that your team reviews Safety Cases, the flagged cases that automated safety monitoring finds.

Using these controls doesn't put a workspace on Enterprise Frontier Safeguards (EFS, in beta). EFS requires your own bucket, and on Anthropic-managed storage Anthropic still stores encrypted copies of the workspace's prompts and responses. You get Enterprise Data Controls by accepting the same terms that grant EFS.